Account switching in Claude depends on which email addresses the accounts use. When an individual Claude account and a Team or Enterprise plan account are tied to the same email address, the user clicks their initials in the bottom left corner and selects the desired account, and a check mark indicates the active one. When the accounts are on different email addresses, the user logs out and then logs in with the other address.